**Q: How much accuracy did reranking with Claude buy in Anthropic's RAG example, and will I see the same?**

For its Level 3 reranking step, the Claude Cookbook guide "Retrieval augmented generation" (July 2, 2024) reported accuracy rising from 78% in the previous system to 85%. Reranking here means having Claude select and reorder the documents returned by vector search. The figures came from a recorded run that used Claude 3 Haiku for generation and Claude 3.5 Sonnet as the judge of answer correctness. Expect different absolute values when you re-run on current models; the guide's Python code calls `claude-haiku-5-5`. The guide's introduction gave a separate figure for all improvements against a basic RAG pipeline: end-to-end accuracy went from 71% to 81%.